**AI Fluency for students: what do I get for finishing, and when?**

Claude Academy course. Does anything show up when I'm done? What triggers it?

**Answer:** You get a completion badge, and passing the final quiz is what triggers it. Once you pass the final quiz of the Claude Academy course "AI Fluency for students", the completion badge is added to your account. Passing means scoring 80% or higher on the quiz's 8 questions, so simply reaching the quiz page at the end of the course isn't the condition. After the badge has been added, your account is where you can look at it and share a verifiable link.